**Clearing, compaction and memory in the research-agent example**

Tool-result clearing, compaction and memory each match one problem of the research agent in the Claude Cookbook context engineering notebook (March 20, 2026, running `claude-sonnet-4-6` on the Claude API). Clearing addresses the roughly 320K tokens of tool results from eight documents of about 40K tokens each. Most of that could be re-read, and the volume is well into the range of context rot, the decline in recall as token count rises. Compaction addresses the agent's running commentary plus the user's follow-ups. Memory lets Session 2 retain what Session 1 found.